**Worked example: from a report to a shared Claude Slides deck**

Priya has a quarterly report and has to brief her leadership team. She works in a Claude chat and builds artifacts, which are pieces of work that Claude keeps open in a panel beside the conversation.

She begins with her material. Claude can build an artifact from the conversation itself, from attached files such as meeting notes, a report or a photo of a whiteboard, from skills, and from connected tools such as a drive, calendar or team chat. Priya attaches the report and asks for a one-page summary as a Claude Doc. To improve the first version, she states who will read it and why: "This is for my leadership team, who will use it to set next quarter's budget."

With the doc finished, she needs slides. One artifact can be the basis for the next, so she doesn't explain the work a second time. She writes, "Turn this Claude Doc into a six-slide deck." She also attaches a deck she likes and says what to take from it: "Match the structure of this deck, not its colors."

Priya rewrites the opening slide by hand, then decides the deck is too long. A change to the whole artifact goes in the conversation, so she types "Cut this to five slides." Because she has edited the deck by hand, she adds that Claude should keep her opening slide.

Nobody else can open the deck yet, since an artifact stays closed to others until it is shared. She clicks Share at the top right of the artifact and chooses what each person can do. The people she invites need a Claude account.